Finding B2B prospects and companies in Claude with FullEnrich involves two small groups of tools, three in each. For lookup lists covering industries, seniorities, and functions with their subfunctions, the FullEnrich plugin provides `list_industries`, `list_seniorities` and `list_functions_subfunctions`. For searching people, companies, or a contact by email address, it provides `search_people`, `search_companies` and `search_contact_by_email`. All six tools are named in the plugin's Claude marketplace listing.